**Q: My team builds internal productivity tools, mostly things that save managers time before meetings. We're going through Anthropic's Agent SDK workshop next week and I'd love an exercise close to our day job. Is there one?**

The `chief-of-staff/` breakout is the closest match. Breakouts are the exercises in `02-breakouts` of the `anthropics/agent-sdk-workshop` repository where you assemble an agent from pre-built tools and sub-agents, and this one covers meeting prep, email drafting and exec briefings.

It is aimed at people who work on workflow automation, productivity or internal tools, which describes your team. As with the other breakouts, you write no code: you pick components and write the system prompt in `config.py`, and the tools read from mock JSON in the breakout's `data/` folder.